`client.beta().organization().users().list(...)` is the method-call chain that the Java and Rust SDKs both use to list members through the Claude Admin API. They part ways on parameters and on the pager's spelling.

| | Java | Rust |
| --- | --- | --- |
| Params | `UserListParams.builder().limit(10).build()` | `UserListParams::new().limit(10)` |
| Auto-paging | `.autoPager()` | `.auto_pager()` |

Rust also needs the crate's `admin` feature, added with `cargo add anthropic --features admin`.